`anthropic_beta_bedrock_agent` is the Anthropic Terraform provider's agent type for Claude Managed Agents on Amazon Bedrock, and `terraform destroy` archives such an agent permanently. Its companions, `anthropic_beta_bedrock_memory_store` and `anthropic_beta_bedrock_memory`, are deleted by that command. All three are `beta_` types with data sources. Agents and memory stores have deletion protection, which makes the provider stop with an error instead of destroying or replacing them while it is on. On this platform, `workspace_id` names an Amazon Bedrock project.